A team building a log-analysis agent on the Claude API added a clever rule: when an incident looks complicated halfway through, the code raises the token allowance for the run. They then noticed that the requests following each adjustment no longer hit the prompt cache.

The allowance is a task budget, the single token allowance shared by all requests in an agent loop and visible to the model as a countdown. Changing a task budget in the middle of a task invalidates the prompt cache. That matters for latency because every uncached input token adds to time to first token.

To keep the cache, the team should choose the budget before the task begins and leave it unchanged until the task ends. The value belongs above what healthy investigations need, since a budget that is too tight can make the model stop early.